One Java client serves a travel app in two ways: it builds long itineraries in the background, and it answers a quick "what should I pack?" box while the traveler watches. The packing box must give up fast, but the itinerary work should keep its generous allowance.

The Anthropic Java SDK allows a timeout on a single request. `RequestOptions`, from `com.anthropic.core.RequestOptions`, goes in as the second argument to `create`, after `params`, the `MessageCreateParams` describing the request:

```java
import com.anthropic.core.RequestOptions;
import com.anthropic.models.messages.Message;
import java.time.Duration;

Message message = client
    .messages()
    .create(params, RequestOptions.builder()
        .timeout(Duration.ofSeconds(30))
        .build());
```

Only the packing call receives the 30-second limit. Itinerary calls made without these options continue under the client's default, which is 10 minutes for non-streaming requests unless the client was configured differently.